# A Conversation About Effort in Session Overrides

Two developers were looking at a TypeScript service built on Claude Managed Agents (beta). Their agent had been created with `model: {id: "claude-opus-5-6", effort: "max"}`, where `effort` is the model's effort level. One session needed its model requests served from a particular geography, so Priya had written this value for `agent` on session create:

```typescript
{
  type: "agent_with_overrides",
  id: "agent_abc123",
  model: { id: "claude-opus-5-6", inference_geo: "global" },
}
```

"The override type is right," Tom said. "`agent_with_overrides` replaces fields for this one session. You could change `system`, `tools`, `mcp_servers` or `skills` the same way, and `version` is optional too."

"Does `inference_geo` count in an override, or only on the agent?"

"It counts. It pins the geography serving model requests, `"us"` or `"global"`, and a per-session `model` override applies it. What effort level do you expect here?"

"Max, from the agent."

"You won't get it from the agent. Once you override `model`, the agent's own `effort` isn't carried over. With the field absent, the session runs at the default effort level for `claude-opus-5-6`."

Priya changed the value:

```typescript
{
  type: "agent_with_overrides",
  id: "agent_abc123",
  model: { id: "claude-opus-5-6", inference_geo: "global", effort: "max" },
}
```

"Now the session's level is set explicitly," Tom said.

"I've seen `effort: {type: "max"}` elsewhere. Is my string wrong?"

"Either works. The field takes the object form or a level string, and the levels are `low`, `medium`, `high`, `xhigh` and `max`."